Before adopting an AI design tool for his agency, a founder wants to hear how another company founder uses one day to day, and whether prototypes make it into real software.

Anthropic published a testimonial on Claude Design from Alex Lieberman, cofounder of Morning Brew and Tenex. Lieberman said: "Anytime I'm working on design directions for Tenex's site, new brand assets, or presentations, Claude Design is the first place I go." He credited "approachable UX with strong taste & design instinct" for making it a core part of his tech stack.

On getting to production, Lieberman said that "the hand-off between Claude Design and Claude Code makes the process of prototype to production seamless." In that handoff, as Anthropic describes it, Claude Code continues from the existing design work instead of starting over from a screenshot. The praise is Lieberman's own assessment.